An engineer who likes strict input checks adds a tighter rule to the Anthropic Terraform provider so that sloppy values are refused, and he also hides one attribute's value from display. Both feel like improvements to him.

For REVIEW.md in the anthropics/terraform-provider-anthropic repository, narrowed validation is a break, since a configuration that was accepted is no longer valid. It lists a value dropped from an enum, matching made case-sensitive, a new length, range, pattern or cross-attribute rule, and `ValidateConfig` or `ModifyPlan` rejecting a value. A new plan-time error is allowed only when every plan it rejects is one whose apply already fails on the base branch, and the pull request has to show that this case's conditions hold.

Hiding the value means making the attribute sensitive. REVIEW.md lists that too, because outputs that expose it fail; it calls this mild but tells the reviewer to say so.